A department head asks her admin, Thandiwe, where the lab's old Claude Science app projects will live after scientists bring them into Claude, and how long they will be kept.

The location depends on whether the work is added. Work that members add is stored in the organization's Claude account, and anything not added stays where it is. Retention depends on the plan:

- **Team:** copies added to Claude are kept under Anthropic's standard data retention practices.
- **Enterprise:** added projects and the chats inside them follow the organization's data retention settings for projects.

If her organization is on Enterprise, Thandiwe should add a caveat. Other items, like artifacts, skills, and memories, may follow different rules, so the project retention setting can't be assumed to cover everything that members bring over from the standalone Claude Science app.